The file `plugins/vertical-plugins/investment-banking/commands/teaser.md` in Anthropic's GitHub repository anthropics/financial-services defines the `/teaser` command of the Investment Banking plugin. It directs Claude to load the `teaser` skill and create a blind teaser, meaning an anonymous one-page company teaser, for the company specified. Claude is told to use a company name if one was provided and, if none was, to ask the user for the company details to anonymize. The body of the file reads:

```markdown
Load the `teaser` skill and create a blind teaser for the specified company.

If a company name is provided, use it. Otherwise ask the user for the company details to anonymize.
```